**"Ephemeral" is pretty vague. How long does a cached prompt stick around if I don't configure anything?**

Five minutes. A Claude API prompt cache entry created with `cache_control: { type: "ephemeral" }` has a default time-to-live (TTL, the entry's lifetime) of 5 minutes. That default applies when you leave out the `ttl` field, as in this system block for the TypeScript SDK:

```typescript
system: [
  {
    type: "text",
    text: "You are an expert on this large document...",
    cache_control: { type: "ephemeral" }, // default TTL is 5 minutes
  },
],
```

If 5 minutes is too short for the spacing of your requests, set the TTL explicitly: `cache_control: { type: "ephemeral", ttl: "1h" }` gives a 1-hour lifetime.